**Q: Somebody swapped our org's default design system in Claude. What event records that, and does it mean the design system itself got edited?**

Query the Claude Compliance API for `claude_artifact_type_default_updated`. It records an organization's default artifact for an artifact type being set or cleared, and the default design system is one example of such a default. It does not signal an edit: neither artifact named in the activity is itself modified.

```
GET /v1/compliance/activities?activity_types[]=claude_artifact_type_default_updated
```

A related type, `claude_artifact_type_pin_updated`, covers pinning or unpinning an artifact for a type, such as pinning a design system so every member sees it in their picker.